`configs` is the option that turns individual members of the Anthropic TypeScript SDK's beta browser toolset (`browser_toolset_20260801`) on or off. Its shape is `{ <member>: { enabled: boolean } }`. When it is unset, four members stay off: `file_upload`, `read_console`, `read_network` and `javascript_exec`. Two of those, `javascript_exec` and `file_upload`, cannot be enabled unless a `confirm` approval callback is also supplied.

```ts
const browser = new MyBrowser(backend, { configs: { read_console: { enabled: true } } });
```

`MyBrowser` is your driver subclass, and `backend` is its connection to the browser.